**Any hard numbers on Grab's Claude-based merchant assistant?**

Anthropic's Grab case study reports three results for the Merchant AI Assistant, the Claude-powered advisor that Grab offers to its merchant partners. The rate at which merchant issues were resolved rose by 5.7 percentage points. Inbound merchant conversations grew by 8%. Negative merchant sentiment fell by 25%. The resolution figure is a change in percentage points (written 5.7pp), while the conversation and sentiment figures are given as percentages.